Every department head at a community health nonprofit has pitched Wei a first task for Claude. Finance has one idea, fundraising has another, and the outreach team has a third. Wei, who coordinates the pilot, cannot start them all and needs a fair way to choose.

The Claude for nonprofits admin guide advises selecting use cases strategically during Activation, the second rollout phase, which aims at first users and early wins. The order it recommends is specific: begin with a horizontal productivity win, meaning one that helps across teams rather than inside a single department, and add department-specific use cases afterward.

Wei therefore picks an everyday productivity task that all three teams share as the opening use case. The requests from finance, fundraising and outreach go into a queue to be added once that first win is in place.